**Q: Implementing the MCP Skills extension by hand for Claude. Which methods, and what goes in each result?**

Three methods carry the skills:

- `skills/list` returns one entry per skill in `skills`.
- `skills/get` returns the current entry for `params.uri` in `skill`. For a connector, each load needs this call.
- `resources/read` returns one `contents` item with the requested `uri` and either `text` or `blob`.

All three results must include `resultType: "complete"`, an integer `ttlMs`, and `cacheScope` set to `"public"` or `"private"`. Here is a `skills/list` result with an example `ttlMs`:

```json
{
  "resultType": "complete",
  "ttlMs": 60000,
  "cacheScope": "public",
  "skills": [
    {
      "uri": "skill://pdf/SKILL.md",
      "frontmatter": { "name": "pdf", "description": "Fill PDF forms" },
      "resources": [
        {
          "uri": "skill://pdf/SKILL.md",
          "digest": "sha256:ee6024f82b2b67a88a67e49b6a8e90d82ce5084f5e5df5cb26c7a3c6d392b3ae",
          "size": 89
        }
      ]
    }
  ]
}
```